Installing and configuring a server on every device is what local Model Context Protocol (MCP) servers require. Someone who wants to skip that per-device setup, and reach the same server from any MCP client that is connected to the internet, should use a remote MCP server. This accessibility is the main advantage that internet-hosted remote servers hold over local ones.